`deployment_run_id` is the path parameter of GetDeploymentRun in Claude Managed Agents (beta), the operation that retrieves a single deployment run, meaning the record of one trigger attempt of a cron-scheduled deployment.

```
GET /v1/deployment_runs/{deployment_run_id}
```

Webhooks supply the value directly. A `deployment_run.*` webhook event carries it as `data.deployment_run_id`, and placing that `drun_` ID in the path returns the run to which the event refers.